Dmitri is building a dashboard for a university research lab and needs to parse the reply he gets when he fetches the lab's agents. His first attempt treated the reply as a bare list and broke immediately.

The List Agents endpoint (`GET /v1/agents`) of the Claude API's Managed Agents beta returns an object with two fields. `data` is the list of agents, an array of `BetaManagedAgentsAgent` objects. `next_page` is an opaque cursor for the next page, meaning a string that is passed back as it is and not interpreted. It is null when there are no more results. With each agent shortened to three fields, a response looks like this:

```json
{
  "data": [
    {"id": "agent_011CZkYpogX7uDKUyvBTophP", "name": "My First Agent", "type": "agent"}
  ],
  "next_page": "next_page"
}
```

Dmitri's parser should loop over `data` and accept either a string or null for `next_page`.